One passage, two copies, two destinations: this is what an application manages when a second model restarts text that a refusing Claude model had already written. The reader's screen should lose the older copy. The conversation sent to the Claude API should not, because complete blocks are returned unmodified, the superseded text among them. So the removal happens in rendering and never in `messages`. The restarted text follows the `fallback` block of Resumable Messages, a beta feature whose header is `resumption-2026-10-08`.